**The least Ruby needed to get schema-shaped JSON from Claude Opus 5.6**

Two statements are enough when a plain JSON schema already sits in a Ruby variable. The first makes a client. The second names the model, caps the reply at 1024 tokens, supplies a user message and attaches the schema so that Claude's structured outputs feature constrains the response. In the Claude Ruby SDK those statements are `Anthropic::Client.new` and `client.messages.create`, with Claude Opus 5.6 selected by `Anthropic::Model::CLAUDE_OPUS_5_6`. Here `schema` is a hash with `additionalProperties: false` on each object.

```ruby
client = Anthropic::Client.new
response = client.messages.create(
  model: Anthropic::Model::CLAUDE_OPUS_5_6,
  max_tokens: 1024,
  messages: [{ role: "user", content: "..." }],
  output_config: { format: { type: "json_schema", schema: schema } }
)
```